The Claude API supports task budgets on 15 models, more than any other platform. A task budget is an advisory token total for an agentic loop, offered in beta through the Messages API. The 15 are three Fable models (5.2, 5.1, 5), three numbered Mythos models (5.2, 5.1, 5), Claude Mythos Preview, five Opus models (5.6, 5.5, 5, 4.8, 4.7), two Sonnet models (5.6, 5.5) and Claude Haiku 5.5. Claude Mythos Preview appears for no other platform.